`exec` is the standard way to end a wrapper script for a Claude Code self-hosted runner, and it handles environment forwarding without extra work. The wrapper, which the runner launches instead of the Claude Code binary, inherits the child's whole managed environment, server-provided environment variables included. Ending with the line below propagates all of it:

```bash
exec "$CLAUDE_RUNNER_CLAUDE_BIN" "$@"
```

A wrapper that spawns the child by some other method has to forward the full environment itself. Self-hosted environments are in public beta on Team and Enterprise plans.